To draft a prompt for Claude and test how it performs, a developer can work directly in a web browser. Opening https://platform.claude.com/ leads to the place where prompts for Claude Platform can be crafted and tested this way. That browser tool is the Claude Console. People who simply want to chat with Claude have a different destination, which is claude.ai.